**How do I switch a plugin on or off, remove it, or change its settings from inside a Claude Code session?**

Four `/plugin` commands handle this in an interactive terminal session. `/plugin enable <plugin>` and `/plugin disable <plugin>` bring up the plugin on the **Installed** or **Built-in** tab and flip its state. `/plugin uninstall <plugin>` goes to the plugin on the **Installed** tab and removes it. `/plugin configure <plugin>`, alias `config`, opens the plugin's `userConfig` dialog, or tells you the plugin declares none.

If the plugin is neither built in nor listed on the **Installed** tab, `disable`, `uninstall` and `configure` respond with a message that ends in `installed in this project`.